**Keep, cache or clear? Choosing what to do with earlier thinking in a long Claude conversation**

In a multi-turn chat on the Claude API, thinking (Claude's reasoning before an answer) can be charged more than once. It is first billed as output tokens when Claude produces it, since thinking has no separate price. A thinking block from that turn that remains in the context is then billed on later turns as input tokens.

**Start by checking what your model keeps.** Retention of earlier blocks varies by model. A block that the API strips or drops costs nothing as input. A block that stays is counted at the length of the full thinking, even if all you received was a short summary. The summary itself was free to write.

**Choose prompt caching when later turns depend on earlier reasoning.** Prompt caching charges the earlier turns, their thinking included, at the cache read rate. That rate differs from model to model, so look up the one for yours. The condition is consistency: hold the thinking settings fixed across the conversation so that the cache keeps matching.

**Choose thinking block clearing when the old reasoning is no longer useful.** Clearing removes thinking blocks from earlier turns. It has two costs. Claude no longer has that reasoning, and the prompt cache misses starting at the first block that was cleared.

| Situation | Better fit |
| --- | --- |
| A tutoring session that builds on earlier steps | Cache, with unchanged thinking settings |
| A chat that has moved on to an unrelated topic | Clear, and accept the cache miss |